**Anthropic mentioned a "Safety Case." Is that just a notification?**

*Someone forwarded me our Enterprise Frontier Safeguards setup notes. I figured a Safety Case was an FYI that we could file away.*

It calls for action. With a Safety Case, Anthropic asks your team to investigate a set of messages. First, Anthropic writes the case as a JSON file to your Case bucket, plus a Transcript file for each message that it has a copy of. Your team then investigates and writes a response file into the same bucket. Finally, Anthropic closes the case.

Enterprise Frontier Safeguards on Claude Platform is in beta. You get it under your agreement with Anthropic, such as the Internal use only terms, the Commercial Terms of Service and the Service Specific Terms.